The backend lead at a company that owns `example.com` wants to publish the company's public MCP server as `com.example/server`. He also worries that a stranger could post junk under the company's name.

In the MCP Registry, the official metadata repository for public MCP servers (currently in preview), the first part of that name is a namespace, written in reverse DNS format and tied to a verified GitHub account or domain. Publishers must verify that they own their namespace through a GitHub, DNS or HTTP challenge. The requirement prevents arbitrary spam submissions, and only the legitimate owner of the domain or account can publish under it. The lead therefore needs to prove ownership of the namespace before publishing. A solo developer using a name like `io.github.username/server` faces the same requirement, tied to a GitHub account.